The server can choose a workspace for a Workload Identity Federation token only when the federation rule leaves one candidate. If the rule has a sole enabled workspace, Claude Platform uses it whenever the request names none. Once a rule covers several workspaces, or all of them, the caller has to name one through `workspace_id` or, with the Anthropic SDK, `ANTHROPIC_WORKSPACE_ID`. For the Default Workspace, send its `wrkspc_...` ID instead of the deprecated but still accepted literal `default`.

```json
{
  "grant_type": "urn:ietf:params:oauth:grant-type:jwt-bearer",
  "assertion": "eyJhbGciOiJSUzI1NiIs...",
  "federation_rule_id": "fdrl_...",
  "organization_id": "<organization UUID>",
  "workspace_id": "wrkspc_..."
}
```